**Q: We're on a model older than 5.5. Does the merchant agent in Anthropic's `commerce-agents` repo run differently for us, and is there anything our host has to do?**

Yes to both. A model before 5.5 gets a different loop in `merchant_agent_runtime`. The context goes in as a second system block, and the loop adds forced grounding reads and the staging reminder. The turn ends on its chips, through `round_closes_turn` in `commerce_common/turn.py`.

Your host needs to watch for compaction. This loop compacts a long `messages` list, so when `turn_complete` has a nonzero `results_cleared`, store the whole list again. "Earlier models" in `docs/deployment.md` compares the two loops.